No pricing premium and the highest availability come together when Amazon Bedrock is allowed to route Claude traffic dynamically over every available region. Four Opus models qualify (Claude Opus 4.7, 4.8, 5, and 5.5), along with two from each other family: Claude Haiku 4.5 and 5.5, Claude Sonnet 5 and 5.5, and Claude Fable 5 and 5.1. In Claude in Amazon Bedrock, this option is called the global endpoint.